# How to point Claude Desktop on 3P at a gateway with a static API key

Claude Desktop on third-party (3P) can send its model requests to an LLM gateway that you host, such as LiteLLM, Portkey or an in-house proxy. These steps cover writing the configuration keys by hand when the gateway issues a static key.

1. **Select the provider.** Set `inferenceProvider` to `gateway`.
2. **Give the address.** `inferenceGatewayBaseUrl` is a string holding the full URL of the inference gateway endpoint. It has been available since version 1.2581.0.
3. **Add the key.** `inferenceGatewayApiKey`, also a string since 1.2581.0, holds the API key for that gateway.
4. **Match the header that the gateway expects.** `inferenceGatewayAuthScheme` (since 1.3036.0) defaults to `bearer`, which sends `Authorization: Bearer`. Choose `x-api-key` to send the credential in an `x-api-key` header.

The resulting values, written as JSON:

```json
{
  "inferenceProvider": "gateway",
  "inferenceGatewayBaseUrl": "https://llm.example.com",
  "inferenceGatewayApiKey": "<key from your gateway>",
  "inferenceGatewayAuthScheme": "x-api-key"
}
```

**Extra headers.** When the gateway routes by tenant or needs an org ID, set `inferenceCustomHeaders`. Its headers go out on every inference request, and the key applies to all providers, not only gateways. A value that changes from one chat, task or Code session to another, such as a client's code, belongs in a tag's `header` instead.

**If a bootstrap server delivers the URL.** The base URL is origin-pinned: a URL delivered that way must share the origin of `bootstrapUrl`, or Claude Desktop drops it. Setting `bootstrapOidc` lifts the limit. It never applies to a value set in an MDM profile, the local configuration file or the Enterprise Admin Console.